Lucía runs operations for a small publishing house. The general defaults for her agent's memory tools suit her, except that she does not want Claude to have the tool that deletes. She asks whether one tool can differ from the rest.

It can. In Claude Managed Agents on Amazon Bedrock, the per-tool override object `BetaManagedAgentsMemoryToolConfigParams` has two fields for this. `enabled`, an optional boolean or null, sets whether the memory tool is enabled and available to Claude. `permission_policy`, also optional or null, sets the permission policy for that tool. Each of them overrides the `default_config` setting.

Her developer writes one entry:

```json
{ "name": "memory_delete", "enabled": false }
```

If Lucía later wants the tool available under a different policy than `default_config` gives, the same entry can set `enabled` to `true` and carry a `permission_policy`.